A data analyst loops over a list of Zoom meeting identifiers, and a few of them begin with a slash. He escaped special characters once, as he would for any web address, and wants to know whether that suffices.

For those identifiers it does not. The `build-zoom-rest-api-app` skill in the partner-built Zoom plugin (anthropics/knowledge-work-plugins) warns that meeting UUIDs beginning with `/` or containing `//` must be double URL-encoded in Zoom REST API paths. In JavaScript that means calling `encodeURIComponent` twice:

```javascript
const uuid = '/abc==';
const encoded = encodeURIComponent(encodeURIComponent(uuid));
const url = `https://api.zoom.us/v2/meetings/${encoded}`;
```

With the example UUID `/abc==`, a single pass yields `%2Fabc%3D%3D`. The second pass turns each `%` into `%25`, producing `%252Fabc%253D%253D`, and this double-encoded form is the one to send.